720p and 1366×768 are the lower-cost image resolutions suggested for computer use with Claude Opus 4.8 when a workload is particularly cost-sensitive. Both deliver strong performance. The ideal setting depends on the use case, so run your own tests to find it. Resolution is not the only thing to vary: experimenting with the effort parameter, which trades intelligence against token spend, can also help tune how Claude Opus 4.8 behaves.